To give several subagents one common cart but a private browser each, an orchestrator using Model Context Protocol (MCP) tools can control who holds which identifier. It creates the cart once through `create_basket()` and hands the same `basket_id` to all subagents. Browsers are created separately: every subagent makes its own `create_browser()` call and keeps the `browser_id` that comes back. Sharing becomes a per-object decision made by the model instead of a scope applied to all state. SEP-2567, created on 2026-03-11, calls such server-issued identifiers explicit state handles.